# Troubleshooting: a Claude Code key is in the wrong file

Each Claude Code setting has a scope, which is the set of files it can go in. The candidates are user settings (`~/.claude/settings.json`), project settings (`.claude/settings.json`), local settings (`.claude/settings.local.json`), managed settings from your organization, and the global config file `~/.claude.json`. If a setting seems to do nothing, check its scope first.

**The PR review status badge still shows in the prompt footer.** The key that turns off the badge, along with the pull request check behind it, is `prStatusFooterEnabled`. It is a global config key, so it belongs in `~/.claude.json` and not in any `settings.json`. Do not confuse it with `prUrlTemplate`, which redirects PR links from github.com to an internal code-review tool and works in any of the four settings files.

**`claude --cloud` does not pick up a self-hosted environment.** `remote.defaultEnvironmentId` selects the default cloud environment and can normally go in any settings file. A self-hosted ID beginning with `ccpool_` is the exception: Claude Code reads it only from user settings, managed settings and `--settings`.

**Background processes bypass the corporate launcher.** `processWrapper` applies on macOS and Linux, and it must be in user or managed settings.

**A sandboxed command cannot clone a repository, send an Apple Event or create a user namespace.** The sandbox isolates Bash commands, and three keys relax it for these cases. `sandbox.allowNewRepositories` permits cloning or creating Git repositories in the working directory on macOS, `sandbox.allowAppleEvents` permits Apple Events on macOS, and `sandbox.allowNestedUserNamespaces` permits user namespaces on Linux and WSL2. Move any of them out of project or local files and into user or managed settings.